**Starting a streamed answer sooner**

When an app streams from the Claude Messages API and never shows thinking text, it can ask for that text to be left out, and the answer then begins earlier. Reasoning blocks come back empty, and so do progress update blocks. The setting is the `"omitted"` value of `display` in the `thinking` object, usable without a beta header:

```json
"thinking": {
  "type": "adaptive",
  "display": "omitted"
}
```

It won't reduce the bill, because `display` doesn't alter what Claude generates or what is charged.